Priya, a planning analyst at a hotel chain, wants to refresh her projections with last month's actual results but is unsure when the books stop changing and who signs off the last steps.

In the typical 5-day close calendar of the close-management skill in Anthropic's finance plugin, the last day is T+5, the fifth business day after month-end. It covers final adjustments, hard close (finalizing the financial statements), period lock, distribution of the reporting package, the forecast update and the retrospective. The controller, financial planning and analysis (FP&A) and finance leadership are responsible.

The skill's checklist for that day adds detail: final adjustments come from management review, the period is locked in the ERP/GL system, and forecasts are updated based on actual results. Priya's refresh therefore falls on T+5. The skill does not provide financial advice, and qualified financial professionals should review close activities.